**Cursor configuration for the Slack MCP server**

The Cursor configuration for the Slack MCP server places a `slack` entry under `mcpServers`, with the URL `https://mcp.slack.com/mcp` and an `auth` block holding `CLIENT_ID`:

```json
{
  "mcpServers": {
    "slack": {
      "url": "https://mcp.slack.com/mcp",
      "auth": {
        "CLIENT_ID": "3660753192626.8903469228982"
      }
    }
  }
}
```

The Slack plugin's configuration for Claude Code is shaped differently. It uses an `oauth` block with the keys `clientId` and `callbackPort` in place of `auth`.